**Our Conditional Access rules are fairly strict. What should I check before allowing Claude Code to use browser sign-in instead of the Entra broker?**

Check consent first: if your tenant requires it, grant consent for the `offline_access` scope. Next, look at your Conditional Access policies. If they check the device, developers' browsers must be set up to identify it, for example Microsoft Edge signed in with the work account on an Entra-joined Windows device, or a macOS browser with Microsoft's Enterprise SSO integration deployed. One policy type can't be met this way: a browser sign-in can't satisfy a policy that requires token protection. Claude Desktop keeps using the operating system's broker after you allow Claude Code's browser sign-in.